Omar, a junior administrator at a regional newspaper, has been asked to get Claude Desktop on 3P (third-party) working with Microsoft Foundry by Friday. Before he starts, he wants to know which access to request from his manager and whether he will repeat the cloud work for every laptop.

He will not repeat it per laptop: the Azure setup steps are completed once per Azure subscription. They cover creating a Microsoft Foundry resource, deploying the Claude models, and then either obtaining an API key or registering an Entra ID application, depending on the authentication approach.

His access request depends on that approach as well. Omar needs permission to create resources in any case. If the newspaper chooses in-app sign-in, where staff sign in with their Entra ID account inside the app, he also needs permission to register an application in Microsoft Entra ID.